**Nested `anthropic.session.turn` spans**

An `anthropic.session.turn` span can be the child of another `anthropic.session.turn` span in a Claude Managed Agents OpenTelemetry trace. The inner span is a turn on another thread, and it has its own `anthropic.model_request` span. A session can have several threads when multiagent orchestration is on. One example turn has this shape:

```text
anthropic.session.turn
  anthropic.model_request
  anthropic.tool_use bash
  anthropic.session.turn        (another thread)
    anthropic.model_request
  anthropic.model_request
```